**I'm the Owner, so why was my attestation refused?**

*Odd one. I hold the Owner role in our claude.ai organization, wrote an attestation with a comment on the Security posture page, and the page wouldn't save it. I thought those checks were for delegated roles.*

They apply to you too. The Security posture page can refuse to save an attestation because of its comment, and role does not affect these refusals. An **Owner**, a **Primary owner**, a member whose custom role has **Owner access**, and a member with **Can manage** all face the same ones.

Roles determine whether a member can see the page, attest on it, clear an attestation, or turn the page off and on. None of them bypasses a refusal caused by the comment, so the comment is the thing to look at.